A high school drama teacher and her crew have filled a shared brainstorming board with ideas for the autumn play: casting, costumes, ticket sales, lighting. Right now she has a question only about the cluster of lighting ideas in one corner, and she needs a way to point at it.

In Claude Whiteboards, the way to ask Claude about one part of a board is to drag a box around that part. The teacher drags a box around the lighting notes and asks her question about them.

Claude Whiteboards is a feature for brainstorming with a team and Claude on one shared board. Anthropic's changelog, which announced the beta on November 10, 2026, states the gesture in one sentence: "To ask about one part, drag a box around it."